**Q: Can anything from Clio ever be traced back to my account? I thought it was always anonymous.**

It can be in one case. Clio is Anthropic's system for aggregated, privacy-preserving data analysis, but Anthropic also uses a different, safety-focused version of Clio to improve its safety systems. Results from safety-focused Clio runs can be linked back to individual accounts. Anthropic has put strict access controls in place for these results, which limit viewing to a small number of authorized staff. The automatic anonymization that you have in mind is described for Clio's other uses, namely research and aggregate analysis of how Anthropic's products are used.